**Q: My server only exposes a few tools, and its capabilities never change. Am I right that mcp-builder's Node checklist doesn't force me to add resources and notifications?**

You're right. In the mcp-builder skill's Node/TypeScript MCP server checklist (anthropics/skills, for projects already on v1 of `@modelcontextprotocol/sdk`), those items sit under "Advanced Features (where applicable)". The group has four items:

- Resources, which expose data by URI, are registered for appropriate data endpoints.
- A suitable transport is configured, either stdio or streamable HTTP.
- Notifications are implemented for dynamic server capabilities.
- The code is type-safe with the SDK interfaces.

The same guide advises using notifications sparingly, only when capabilities genuinely change. It suggests stdio for command-line tools, local development and subprocess integration, and streamable HTTP for web services, remote access and multiple clients.